**My understanding is that Scite's citations do more than list papers, and that they show how other scientists responded to a study. Is that right?**

That matches what Scite's listing in the Claude marketplace says. According to the listing, every response Scite gives is backed by real scientific sources. The citations attached to those responses are described as showing "how studies have been supported, disputed, or contextualized by other researchers." So a citation, in Scite's account, carries information about a study's reception among other researchers. It can indicate that others backed the study's findings, that others challenged them, or that others placed the work in context. The listing names those three kinds of treatment: supported, disputed, and contextualized.